After buying a rival, a moving company runs its quote-drafting service on Azure Kubernetes Service (AKS) under two Microsoft Entra tenants. The developer expects to look up signing keys by hand for the newcomer and attach them to the existing Claude API configuration.

Neither step matches how Workload Identity Federation treats Entra. A federation issuer is Anthropic's record of who issues the tokens, and every Entra tenant being federated gets a record of its own. For keys, use discovery mode: Entra publishes an OIDC discovery document at the tenant-specific issuer URL, so `jwks` is set to `{"type": "discovery"}`.

For v2.0 tokens, the acquired tenant's issuer is:

```json
{
  "name": "azure-acquired-tenant",
  "issuer_url": "https://login.microsoftonline.com/<TENANT_ID>/v2.0",
  "jwks": { "type": "discovery" },
  "max_jwt_lifetime_seconds": 7500
}
```

Here `<TENANT_ID>` is the second tenant's ID. The issuer can be created through the Claude Console's **Connect workload** wizard or the Admin API.